**The `⊘ Disabled` label for MCP servers in Claude Code**

A disabled MCP server stopped receiving a health-check connection from Claude Code's inspection commands as of August 20, 2026. In its place, version 2.1.238 introduced the status `⊘ Disabled`, shown without connecting to the server. Two commands were affected by this change and display that status: `claude mcp get` and `claude mcp list`.